# How to give yourself access to Claude Models on Google Cloud (Anthropic managed)

Each developer who calls Claude through this service completes four steps, in order, in their own terminal. Replace `my-project-id` with your Google Cloud project ID, `you@example.com` with your Google account, and `wrkspc_01AbCdEf23GhIj` with the ID of your Anthropic workspace.

**1. Point gcloud at the project.** The second command shows which project gcloud is using.

```bash
gcloud config set project my-project-id
gcloud config get-value project
```

**2. Grant the role.** The identity that makes the calls must hold `roles/claude.user` on the project.

```bash
gcloud projects add-iam-policy-binding \
  my-project-id \
  --member="user:you@example.com" \
  --role="roles/claude.user"
```

This command works only if you have permission to change the project's IAM policy. If you lack it, ask your admin to run the command for your account.

**3. Sign in with Application Default Credentials (ADC).** The SDK client takes its Google access token from ADC. The first command is the sign-in for local development, and the second checks that ADC works.

```bash
gcloud auth application-default login
gcloud auth application-default print-access-token
```

**4. Export two variables.** They give the SDK client your project ID and workspace ID. Run your Python code from this same terminal.

```bash
export ANTHROPIC_GOOGLE_CLOUD_PROJECT="my-project-id"
export ANTHROPIC_GOOGLE_CLOUD_WORKSPACE_ID="wrkspc_01AbCdEf23GhIj"
```

A developer who wants only Claude Code stops after step 3, because Claude Code reads the project ID and workspace ID from its own settings file.